**Our admin already set the Teams message tool to Always allow, yet in Cowork I still can't choose Always allow for it. What's missing?**

Check an organization setting that applies to Cowork. The Microsoft 365 connector has tools that need confirmation: sending or forwarding email, sending Teams messages, creating, changing, deleting, or responding to calendar events, and setting an automatic reply. In Cowork, users can choose Always allow for those tools only when the setting named Allow "Always allow" for connector tools is on. While it's off, the choice isn't available to you in Cowork, whatever the admin saved for the tool. Organizations that have enabled HIPAA are a separate case: there, an admin's Always allow doesn't end the limit on these tools.